**Getting a local PNG file into a Claude prompt**

Sending Claude a picture from disk starts with reading the file's bytes and encoding them as a base64 string. That string goes in the `data` field of a `source` object, next to `"type": "base64"` and `"media_type": "image/png"`. Wrap the `source` in a dictionary with `"type": "image"`, put it first in a `user` message's `content` list, and follow it with a `{"type": "text", "text": ...}` block holding your question. The result is the Messages API image content block, in the form used by the Claude Cookbook's vision notebook of May 8, 2024. A Python example:

```python
import base64

with open("receipt1.png", "rb") as image_file:
    base64_string = base64.b64encode(image_file.read()).decode("utf-8")

image_block = {
    "type": "image",
    "source": {"type": "base64", "media_type": "image/png", "data": base64_string},
}
text_block = {"type": "text", "text": "Output the name of the restaurant and the total."}

message_list = [{"role": "user", "content": [image_block, text_block]}]
```